**After each test run I'd like to tidy up with `.archive()` on the Claude Managed Agents session, like closing a file handle. Good habit?**

No. Archiving is permanent on every Managed Agents resource, and there is no unarchive. An archived agent, environment, session, vault or credential becomes read-only for good.

The damage spreads further with shared resources: new sessions can't reference an archived agent or environment, although sessions that already exist continue. Keep `.archive()` out of cleanup code for sessions and for production agents, environments, vaults and memory stores. Archive or delete a resource only when its owner has explicitly asked for it.